# Design note: where a resumable reviewer keeps its state

The Claude Cookbook's `scheduled_review.py`, a Python Claude Agent SDK script published on August 26, 2026, reviews a repository on a schedule and resumes the previous run's session each time. That continuity rests on two local files, and both must survive from one cycle to the next.

The first is `.last_review_session`, the session file that the script keeps beside itself in its service directory, the directory it runs from. The second is the session transcript. The SDK writes it under `~/.claude/projects/`, or under the `projects/` directory inside `CLAUDE_CONFIG_DIR` when that variable is set.

**Decision: the service directory sits outside the reviewed repository.** With that separation, a clean checkout or a branch switch cannot delete the session file, and the file never appears among the files that the reviewer reads. A service directory placed inside the repository is refused at startup with a usage line carrying `reason=service-directory-inside-repository`.

**Decision: the repository also sits outside the service directory.** By default the script denies itself `Read` access to the service directory, which keeps the file holding the API key out of any finding. The same denial would blind a review of a repository stored there, so the script refuses that layout with `reason=repository-inside-service-directory`.

**Recovery when the transcript disappears.** A resumed run that fails with `subtype=error_during_execution` exits 1 and prints:

```
SESSION-FILE-CLEARED: next run reviews cold
```

The usual cause is a saved session that no longer resumes, most often because its transcript under `~/.claude/projects/` is gone. A transient connection failure takes the same path, which trades one cold rebuild for self-healing. In either case the following cycle starts without a session and rebuilds the baseline review.